**When missing tasks stop a merge**

An eval that cannot see the chains a change touches has not really measured that change. For this reason, a merge of two subagents halts when Claude finds a chain or a possible break with no task behind it, and Claude reports the gap. A missing chain task must be added before the change goes ahead; a missing break task is left for the person to decide. Anthropic's single-agent-loop-kit sets out this rule in its merge step, which has Claude consult the "Break map" in `PLAN.md` first.